When a refusal arrives and no backup model tried again, check the request for a schema. If the requested model or a fallback model is later than Claude 5.5, the Claude API's server-side fallback beta can stop there. On streams only, the cause may be a truncated strict tool call, or text already sent under a JSON output format. In either mode, it may be schema-mismatched output before the refusal, or a schema unenforceable on the fallback model. These are the fallback limits for structured outputs and strict tool use.